**Two routes to the same failing status**

A current value that falls short of the recommended value is one way for a security control to fail in the Claude Compliance API. The other way is an attestation of a kind that the security posture endpoint, `GET /v1/compliance/organizations/{organization_id}/security_posture`, leaves out of its response. Either situation can produce the `status` value `failed`. In the second case the cause is not visible in the control's `attestation` field, which is null for such attestations.